A newsroom upgraded its fact-checking agent to a new Claude model, yet three things still run on the old one: a web tool that requests a fixed version, a nightly scheduled job, and an editor agent that lists the fact-checker.

This is expected in Claude Managed Agents (beta). Updating an agent gives it a new version, while version pins, scheduled deployments, and agents that list it stay on the old version. Each needs its own move: pin the new version where sessions are created, move the scheduled deployment to it, and update the editor agent so that its list references it.

That last step has a knock-on effect. The editor agent now has a new version as well, so the newsroom repeats the check for its pins, its deployments, and any agent that lists it.